A nonprofit's events coordinator has seen volunteer decks with spinning transitions, cartoon pictures and playful fonts. He wants a model for telling Claude what to keep out of documents.

The applying-brand-guidelines example skill in Anthropic's claude-cookbooks repository, a package of brand instructions for Claude, ends its quality standards with a list of prohibited elements:

```markdown
Never use:
- Clip art or stock photos without approval
- Comic Sans, Papyrus, or decorative fonts
- Rainbow colors or gradients
- Animations or transitions (unless specified)
- Competitor branding or references
```

Two of the five bans carry a condition. Clip art and stock photos are barred only when they lack approval, and animations or transitions are barred unless specified. The bans on Comic Sans, Papyrus and decorative fonts, on rainbow colors and gradients, and on competitor branding or references state no exception of their own.